**Claude's working tools in late summer 2025: running code, viewing files, reading the web**

Between July 28 and September 10, 2025, three tool releases on the Claude API changed what an agent built on Claude could do.

The text editor tool was updated first. The version named `text_editor_20250728`, released on July 28, 2025, corrected some issues found in earlier versions. It also introduced `max_characters`, an optional parameter that sets the truncation length when a large file is viewed. A developer whose agent opens long log files can use it to decide how much text a view returns.

The code execution tool, which lets Claude run code, followed with a second version in beta on September 2, 2025. The original tool ran Python only. Version 2 replaced it with Bash command execution and direct file manipulation, and that includes writing code in languages other than Python.

Web fetch came last, in beta on September 10, 2025. With it, Claude retrieves the complete content of webpages and PDF documents that have been specified.

Each tool answers a different need. To read a PDF published online, Claude uses web fetch. To run shell commands or write a program in a language other than Python, it needs version 2 of code execution. To control where the view of a large file is cut off, the developer selects `text_editor_20250728` and supplies `max_characters`.